A request about personal data is not fulfilled until possible exemptions have been checked. Several grounds recur across regulations. The data may be needed to defend or establish legal claims, or a legal obligation may require keeping it. Public interest or official authority may apply. For erasure requests, freedom of expression and information is a ground. Archiving in the public interest or scientific/historical research is another. These five common exemptions are listed in the compliance-check skill of Anthropic's Legal Productivity Plugin, which does not provide legal advice.